**An AI assistant gave me a type that doesn't compile**

*A code generator wrote `new SystemTextBlockParam { ... }` for my Claude system prompt, and the build can't resolve it. Am I missing a `using` or a NuGet package?*

Nothing is missing, because the Claude C# SDK never defines `SystemTextBlockParam`. System prompt blocks are the ordinary `TextBlockParam` objects also used for message text.

The request's `System` property has the type `MessageCreateParamsSystem?`, a nullable union of two shapes. One is a plain `string`, and the other is a `List<TextBlockParam>`:

```csharp
// as a string
System = "Answer in French.",

// as blocks
System = new List<TextBlockParam> {
    new() { Text = "Answer in French." },
},
```

Swap the invented type for `TextBlockParam` and keep the collection a concrete `List<TextBlockParam>`, since an array literal does not convert to the union.